`CLAUDE.md`, the markdown instruction file that Claude Code loads at session start, is not re-read from disk on each turn. If you edit it in the middle of a session, the change is picked up the next time you run `/compact` or open the file through `/memory`. Without either of those steps, the edit takes effect in your next session.